**Q: We've always left effort unset on our Claude calls. If a refactor starts sending the model's default value explicitly, do our prompt caches reset?**

A: No. Setting `output_config.effort` to the model's default is treated the same as leaving it out, so Claude prompt caching invalidates nothing.

A real change of value is different. It can invalidate cached message blocks, and on some models the tools and system caches go with them. If you need to adjust effort partway through a conversation, check whether your model supports per-message effort. On those models, you can carry the effort change in a `role: "system"` message inside `messages`, and the cached prefix stays intact.